**I'm new to this. Could you walk me through what a parallel multi-agent system might look like at a lender?**

Anthropic's "Building Effective AI Agents" guide sketches a hypothetical financial risk assessment for loan applications and investment proposals. After a request is submitted, a data aggregation agent collects the relevant information, such as credit reports, financial statements and market data. Four agents then analyze it simultaneously, each with its own tools: a credit risk agent, a market risk agent, an operational risk agent and a regulatory compliance agent. Next, a risk aggregation and decision engine consolidates their assessments and weights them according to institutional policies. Decision makers finally receive risk scores, approval/denial recommendations and detailed analysis reports.